**Denying or asking about an MCP tool call by one parameter**

Since Claude Code 2.1.352, a settings file can hold a deny rule or an ask rule that is tied to a single parameter of an MCP tool rather than only to the tool's name. The rule writes the tool name first, then the parameter and its pattern in parentheses. Anthropic's changelog illustrates the syntax with a rule on the `repo` parameter of a GitHub pull request tool:

```
mcp__github__create_pull_request(repo:acme*)
```